**Checking my notes: Zoom Phone directory backup routing rules have five scopes, all admin or master only. Correct?**

That matches the granular OAuth scopes reference in the Zoom plugin for Claude (anthropics/knowledge-work-plugins). Its Routing Rules group has five endpoints for directory backup routing rules. Listing them uses `phone:read:list_routing_rules`, getting one uses `phone:read:routing_rule`, adding one uses `phone:write:routing_rule`, updating one uses `phone:update:routing_rule`, and deleting one uses `phone:delete:routing_rule`. Each is shown only with `:admin` or `:master` appended, as in `phone:update:routing_rule:admin` and `phone:update:routing_rule:master`. The list scope is the only plural one and carries the `list_` prefix, so listing and getting are separate read scopes.